Search, mail, calendar, and Teams all respond, yet Word and PowerPoint files can't be read: this pattern in the local Microsoft 365 connector, the server that Claude Desktop on 3P runs on each user's device, indicates a network block. The PDF version of the file comes from a host that a firewall or proxy is stopping. The first fix is to allow `*.svc.ms`, which is among the network hosts listed for setting up the connector. Should reading still fail, the firewall or proxy log shows which other host to allow.